Hana, the only IT person at a design agency, edited a settings file on the team's Macs and restarted Claude Desktop. The shared SSH connection still doesn't appear for her users, who sign in with Claude accounts.

When an SSH settings key such as `sshConfigs`, `sshHostAllowlist`, or `disableDesktopLocalSessions` doesn't apply in Claude Desktop, the first check is where the key was put. The keys belong in Claude Code's managed settings. If a computer has both an MDM policy with any policy key set and a managed settings file, Desktop by default ignores the SSH keys in the file. Desktop's own device management policy is also the wrong place.

For a managed settings file, such as `/Library/Application Support/ClaudeCode/managed-settings.json` on macOS, Hana confirms two more things: the file is valid JSON, and each user's account can read it.